**Q: How do I stop Claude from calling a task finished before it has run the tests?**

Make verification part of what "done" means, and write that down in CLAUDE.md, the file that holds your instructions for Claude. Claude Academy's AI-native SDLC playbook gives this wording:

```markdown
Run the tests before reporting a task complete, and show the output.
```

The line asks for two things. Claude runs the tests before it reports completion, and it shows you what they printed, so you see the result itself. If your organization wants this verification guaranteed, implement it as a hook.